**Q: `compaction_control` fields? Which are mandatory?**

Only `enabled` is required. The `compaction_control` parameter belongs to the Anthropic Python SDK tool runner (`client.beta.messages.tool_runner`, SDK 0.74.1 or later) and controls automatic summarization of long conversations. The Claude Cookbook tutorial of November 24, 2025 describes four fields:

- `enabled` (required): a Boolean that turns compaction on or off.
- `context_token_threshold` (optional): the token count that triggers compaction.
- `model` (optional): the model that writes the summary.
- `summary_prompt` (optional): a custom prompt for generating summaries.

The smallest working value passes just the required field:

```python
compaction_control={"enabled": True}
```

On Opus 4.6, server-side compaction is the recommended route and needs no SDK-level configuration.